Staff find an AI use policy easier to recognize and follow when it uses their own words. A nonprofit can get that wording by collecting anonymous staff answers about AI use and having an Owner paste them into the organization's Claude account. Claude is asked to sort them into encouraged, ask-first and not-permitted lists, to propose connectors to approve first or hold back, and to write a "you said, we decided" note of three sentences for staff. Nothing enters the one-page policy until the person signing it has reviewed the draft with the Owner. This drafting step comes from Anthropic's Claude Academy tutorial for nonprofits.